The step-up authorization flow is how an MCP client requests additional scopes incrementally after a server challenges it. In Model Context Protocol (MCP) authorization for HTTP-based transports, version 2026-07-28, a client that re-authorizes SHOULD ask for the scopes named in the `WWW-Authenticate` challenge together with every scope it was granted earlier. Carrying the earlier grants forward avoids the loss of permissions that other operations still depend on.